**Q: New to this. Does the group behind skills in MCP cover sample code or how-to guidance, or am I on my own with the raw spec?**

Both are within the scope of the Skills Over MCP Working Group, the Model Context Protocol (MCP) group that defines how agent skills (rich, structured instructions for agent workflows) are discovered, distributed, and consumed.

On the code side, its scope includes reference implementations: SDK components and reference servers that demonstrate patterns for skill discovery and consumption. On the writing side, its scope includes documentation, meaning specification sections and guidance covering skill authoring, discovery, and consumption.

One limit applies to client developers: the group can document patterns, but it can't require a client to behave in a specific way.